Which packages supply the client when a Java project starts using the Claude API? Two import prefixes in the Java SDK are set aside for it: `com.anthropic.client` and, nested inside it, `com.anthropic.client.okhttp`. Between them they contain the client classes, named `AnthropicOkHttpClient` and `AnthropicClient`. Message types, Batch API types, JSON types and exceptions are imported from other packages.

```java
import com.anthropic.client.okhttp.*;
import com.anthropic.client.*;
```